Finding a seat tier or directory group in a long Claude for Government dropdown got a search box in release 2026.12.16.1, with the organization's in-use tiers and groups listed first across those Admin Console lists. To view tiers on which the organization holds no seats, administrators could use a switch placed under the list on the **Tiers** page.